Ravi's scheduling app for a chain of fitness studios can pop up a question for the user in the middle of a task, such as confirming a class cancellation. He wants the servers his app connects to to know that they may ask such questions through it.

In the Model Context Protocol (MCP), version `2026-07-28`, this is elicitation, a client primitive that lets servers request additional information from users or ask for confirmation of an action. The client announces support in the `_meta` field of its requests:

```json
"io.modelcontextprotocol/clientCapabilities": {
  "elicitation": {}
}
```

The entry `"elicitation": {}` states that the client can gather additional input from the user when the server requests it. Client capabilities are declared on every request, so Ravi includes the entry each time. Servers then request input with the `elicitation/create` method, delivered through the Multi Round-Trip Requests pattern.